A product launch is over, and the marketing coordinator's temporarily raised Claude cap should go back to whatever her colleagues get. The administrator had planned to look up the standard number and type it in by hand.

Deleting the override returns her to the default without copying any number. In the Claude Enterprise Admin API (public beta, Enterprise organizations with usage credits enabled), `DELETE /v1/organizations/spend_limits/{spend_limit_id}` removes a per-user override, and the member falls back to the inherited seat-tier, group or organization default limit. It requires the `write:spend_limits` scope.

```bash
curl -X DELETE "https://api.anthropic.com/v1/organizations/spend_limits/spl_01RsTuVwXyZaBcDeFgHiJk" \
  -H "x-api-key: $ANTHROPIC_ADMIN_KEY"
```

The response confirms the removal:

```json
{ "type": "spend_limit_deleted", "id": "spl_01RsTuVwXyZaBcDeFgHiJk" }
```

The ID must belong to a per-user override. A seat-tier, group or organization row returns 400 "Only per-user spend limits can be deleted via this endpoint."